**The MCP Core Primitives Working Group and the tool result problem**

The Model Context Protocol (MCP) has a working group dedicated to its basic building blocks. The Core Primitives Working Group coordinates proposals that improve MCP's core primitives, and the MCP roadmap names it under a priority area called Improved Primitives. Its present attention is narrower than its name suggests. The group currently concentrates on tool results, meaning what comes back to a client from a tool call, and it divides the subject into three problems: shape, stability and audience.

*Shape* concerns the result contract itself. Four elements take part in it: `content`, `structuredContent`, `outputSchema` and audience annotations. Across these elements, the format of a result and its audience are mixed together. Implementers who look for clarification find that specifications, extensions and host documentation give conflicting guidance on how results are handled.

*Stability* concerns whether a result type stays the same. The group's charter, dated 2026-11-11, states that client implementations have no stability guarantee for tool result types. One tool, given identical inputs, can return different result schemas from one call to the next, at different points in time, and to different clients.

*Audience* concerns who receives the data. The fields `content` and `structuredContent` encode a result's format and leave its destination open. A single call can have four kinds of consumer: the model, programmatic code, an MCP App view and the user. Each may need different data from that call, so the group's work in this area is about keeping audience distinct from format in the result contract.